**Q: Copied `claude-mythos-5-2` from our Google Cloud setup into a bedrock-runtime config. Reviewer flagged it. Why?**

Your reviewer is right: Amazon Bedrock (bedrock-runtime) uses its own ID for Claude Mythos 5.2, with a `global.anthropic.` prefix in front of the name:

```
global.anthropic.claude-mythos-5-2
```

The plain `claude-mythos-5-2` you copied is the ID for the model's other four platforms: the Claude API, Microsoft Foundry, and Claude Models on Google Cloud in both its Google managed and Anthropic managed forms. Having the correct string doesn't grant access by itself. On Bedrock, as on every platform, Claude Mythos 5.2 is available only to organizations verified through Anthropic's verification programs.